`cma-server sched -config /etc/cma-server/config.yaml` manages dynamic workflow runs (beta), the background executions of agent-written scripts on a self-hosted Claude Managed Agents server. What follows it selects the action:

* `runs` lists the open runs, which gives you the session ID and the run ID.
* `end-run <session-id> <run-id>` ends a single run.
* `end-run <session-id> --all` ends all of that session's runs.

A run that you end can't be resumed.